Volunteers at a marathon text questions to a race-day helper: where the water stations are, when a road reopens. The PHP backend gives Claude Opus 5.6 the same long event manual as standing instructions on every message, and the developer wants that manual reused instead of handled as new each time.

Prompt caching fits this case. In the Anthropic PHP SDK, `system:` takes an array of text blocks, and the last block gets `'cacheControl' => ['type' => 'ephemeral']`. Array-shape syntax with camelCase keys is the idiomatic form.

```php
$message = $client->messages->create(
    model: 'claude-opus-5-6',
    maxTokens: 16000,
    system: [
        ['type' => 'text', 'text' => $eventManual, 'cacheControl' => ['type' => 'ephemeral']],
    ],
    messages: [['role' => 'user', 'content' => 'When does Bridge Street reopen?']],
);
```

For a 1-hour TTL (time to live), the marker becomes `'cacheControl' => ['type' => 'ephemeral', 'ttl' => '1h']`.